"Retention period for Claude Tag sessions" is the setting that Enterprise organizations use to delete Claude Tag sessions automatically. It is located in Organization settings > Data and privacy. Once an organization sets the period, the setting can delete sessions that stay inactive for longer than that period. Anthropic announced this option on December 4, 2026. A session removed this way can't be restored.